**Q: Why would the hiring-screener skill reject "Strong communicator" as a requirement? It's on every job ad I've seen.**

A: Because it can't be checked against a resume. The rubric reference for the hiring-screener skill in Anthropic's Small Business plugin requires every criterion to be checkable, since vague criteria get scored on impressions. It calls "Strong communicator" unmeasurable from a resume and says that in practice it becomes a proxy for writing polish, which is a proxy for schooling. The wording it prefers is "Has worked directly with commercial customers on site — scheduling, explaining work, handling complaints." That version gives the screener something to look for and quote.